**Silencing OpenTelemetry spans for a single Anthropic PHP client**

*One of our Claude API clients shouldn't emit spans. I figured tracing was all or nothing, meaning I'd have to remove the globally registered OpenTelemetry tracer provider from the whole PHP app. True?*

No, the Anthropic PHP SDK has a switch for each client. Pass `false` as the `openTelemetry` constructor argument, and spans are turned off for that one client:

```php
use Anthropic\Client;

$quietClient = new Client(openTelemetry: false);
```

Send the requests you don't want spans for through `$quietClient`, and leave your global registration in place for the other clients. The `openTelemetry` argument is the same one that accepts an array of options such as `tracerProvider` and `traces`. Giving it the boolean `false` in place of an array is the way to disable spans.